Two rules fix the date window used to compute Claude API rates from an organization's own spend and token reports. First, the window opens and closes on UTC midnights. Second, it closes no later than a cutoff that the reports themselves supply. In Anthropic's Usage and Cost Analytics API, the `/cost` endpoint (`GET /v1/organizations/analytics/cost`) and the `/usage` endpoint (`GET /v1/organizations/analytics/usage`) each hand back a value named `data_refreshed_at`. Compare the pair, keep the earlier one, and set `ending_at` at or before it on both reads.